`primary_owner` is the only role in a Claude Enterprise organization that an Admin API key with the `write:members` scope can't sign out. Calling the beta endpoint `POST /v1/organizations/users/{user_id}/sign_out` on the organization's own primary owner returns 400 with the error code `cannot_sign_out_primary_owner`. The Members page is no alternative, because no one in the organization can sign out the primary owner there either. The primary owner signs out their own sessions from their account settings in claude.ai.